**Sandbox `reason` `overridden` (Claude Desktop SSH sessions)**

`overridden` means that Claude Code managed settings on the SSH host replace the organization's Claude Desktop policy, even when they don't mention the sandbox, or that they turn the sandbox off or loosen it. With `sshHostSandboxUnavailable` set to `refuse`, entries in `sandbox.excludedCommands` are also a cause. The session message reads: "Your organization's sandbox policy isn't fully applied on `<host>`, so shell commands there may go beyond its limits". The check needs Claude Desktop 2.26454.0 or later. In 20.24353.0 or later, a host whose settings turn the sandbox off shows no such message.